Lucas writes a booking server on the Model Context Protocol (MCP). He has three design questions about the inputs it collects: pre-filled values, fixed lists of choices, and steps that happen at a separate web address. He wants to see what the protocol project has formally decided.

His questions line up with three Specification Enhancement Proposals (SEPs) on the MCP feature called elicitation. SEPs are the primary mechanism for proposing major MCP changes, and these three are Standards Track with status Final, meaning finalized with the reference implementation complete.

SEP-1034 (created 2025-07-22) supports default values for all primitive types in elicitation schemas. SEP-1330 (created 2025-08-11) covers elicitation enum schema improvements and standards compliance. SEP-1036 (created 2025-07-22) covers URL mode elicitation for secure out-of-band interactions.

Lucas finds them on the MCP docs site at `/seps/1034`, `/seps/1330` and `/seps/1036`.